The `main.py` in the app bundle installed by m5-onboard, a skill in Anthropic's cwc-makers plugin for M5Stack devices such as the Cardputer-Adv, lives at `/flash/`. It takes over the boot flow and shows a simple menu over `/flash/apps/`. It never touches BLE (Bluetooth Low Energy) itself, so the controller stays pristine for whichever app the user picks.